**On Claude Haiku 4.5, my agent's reasoning seems to survive through its tool calls and then vanish when the user replies. Bug?**

That is the default behavior. Claude Haiku 4.5 keeps thinking blocks only for the turn in progress. Sending a tool result back to the Claude API continues that turn, so the thinking stays in the context through the tool loop. Once you send a user message that isn't a tool result, the model strips the earlier thinking blocks. Claude Sonnet 4.5, Claude Opus 4.1, Claude Opus 4 and Claude Sonnet 4 work the same way on platforms that still serve them. Thinking block clearing is the way to change this default.